**I have the issuer URL from my `wag` credential. Where am I supposed to enter it?**

It goes to the MCP server's side. Workload authorization grants, a by-request beta for Claude Managed Agents on the Claude API, let an agent call an OAuth-protected MCP server under its own identity. The issuer URL identifies your organization, and you register it with that MCP server's authorization server.

The exact place differs from server to server. Search the server's documentation or admin settings for how to accept workload authorization grants. Once you find it, do two things: register the full issuer URL, in the form `https://identity.anthropic.com/issuers/iss_abcdefghijklmnopqrstuv`, and give your agents access.